Two tickets land in Leon's help desk queue at a manufacturing plant, both from engineers who tried to add a marketplace or plugin in Claude Desktop on third-party (3P). Both lead to `allowedEgressHosts`, the administrator's list of allowed hosts.

The first ticket quotes "Network access to “`<host>`” is blocked by egress settings." The message names the host, so the fix is to add that host to `allowedEgressHosts`.

The second quotes "`<plugin-name>` is installed, but some packages that come with it couldn’t be installed." Here Leon checks that `allowedEgressHosts` allows the download hosts in the plugin's lockfile.

Before anything is added, he notes that Claude's web fetch and shell commands can also reach those hosts. On a host that many organizations share, such as `registry.npmjs.org`, a command can send data to an account outside the company.